**Q: Need a cheat sheet: every place I can set the max span content size for Claude tracing.**

The limit caps how much prompt and response content one OpenTelemetry span holds in Full content mode, and it defaults to 0.75 MB. In the Anthropic SDK the setting is `traces.max_content_bytes`, spelled differently in these languages:

- TypeScript, Java and PHP: `traces.maxContentBytes`
- C#: `Traces.MaxContentBytes`
- Go: `option.WithOpenTelemetryTracesMaxContentBytes()`

For a destination, use the Claude Console while adding it:

1. Set **Span content** to **Full content**.
2. In the **Traces** section, open **Advanced**.
3. Set **Maximum content size in MB**.